Missing `webhook-*` signature headers are expected while an organization has no signing secret, since Anthropic adds them only once one exists. Other headers don't depend on that secret. Each request declares `Content-Type: application/json`, sets `Accept-Encoding: identity`, and identifies itself with `User-Agent: anthropic-dlp/1`, and it includes whatever custom headers the administrator set up. Together these form the headers of an Inference hooks request, the `POST` that asks a Claude Enterprise organization's AI security server for a verdict. The feature is exclusive to Claude Enterprise.